**Logging out costs shortcuts and scheduled tasks**

Saved shortcuts and scheduled tasks are lost when a user logs out of the Claude in Chrome extension. That matters because logging out is how the extension gets moved to a different claude.ai organization, which is needed when it doesn't match the one Claude Code uses. Other remedies for connection errors should come before this step. If the switch is still required, sign out from the extension's settings, sign in again, and pick the organization listed by `/status` in Claude Code.